When nginx serves a Zoom Realtime Media Streams (RTMS) app under a path prefix, the client has to open its Socket.IO connection on the same path that nginx is configured for. One way to do so is to read `window.location.pathname` and choose `/my-app/rtms-socket` if the prefix is present, or `/rtms-socket` otherwise, with `/my-app` standing in for the real prefix:

```javascript
const socketPath = window.location.pathname.includes('/my-app') 
    ? '/my-app/rtms-socket' 
    : '/rtms-socket';
const socket = io({ path: socketPath });
```

This `socketPath` pattern comes from the RTMS quickstart of the Zoom plugin in Anthropic's knowledge-work-plugins repository.